**Resume keeps skipping cases that only hit an API error**

*Some cases in my Claude eval died on harness problems. I wrote them to `results.jsonl` as failures, and now restarts never try them again. Fix?*

Those rows occupy the `(case, rep)` slot, meaning the case plus its repetition number, so resume treats them as done. Harness failures must stay out of that slot. Log them in an errors sidecar such as `errors.jsonl`.

Treat the sidecar as append-only across resumes. A `(case, rep)` shows up there once for each failed attempt, so repeats are expected. When a later attempt succeeds and lands in `results.jsonl`, that row supersedes the error rows for the same pair; you leave them in place.